# Briefing: audio and system libraries for Zoom Meeting SDK apps on Linux

**Audience:** engineers preparing an Ubuntu or CentOS environment, including a Docker container, for a Zoom Meeting SDK app. The guidance is from the Meeting SDK Linux reference in the Zoom plugin, which is partner-built and published in the anthropics/knowledge-work-plugins repository.

**Audio in Docker.** An app that has no audio in Docker is fixed with a configuration file at `~/.config/zoomus.conf`. The file must be created before the app runs, and its contents are two lines:

```
[General]
system.audio.type=default
```

**What the audio looks like.** The reference specifies raw PCM as the audio format. Its sample rate is 32000 Hz, its bit depth is 16-bit, and its channels may be mono or stereo.

**Missing XCB libraries.** Two shared libraries may be reported as not found: `libxcb-image.so.0` and `libxcb-keysyms.so.1`. Installing the XCB packages in the table clears those messages.

**Mesa failure.** The error `libGL error: MESA-LOADER: failed to open swrast` is answered by installing Mesa packages. The CentOS command has one more package than the Ubuntu command, `mesa-libGL-devel`.

| Problem | Ubuntu | CentOS |
|---|---|---|
| XCB libraries not found | `apt-get install libxcb-image0 libxcb-keysyms1` | `yum install xcb-util-image xcb-util-keysyms` |
| libGL `swrast` error | `apt-get install mesa-libGL mesa-dri-drivers` | `yum install mesa-libGL mesa-libGL-devel mesa-dri-drivers` |